"Assignment Architecture" is an exercise in the Claude Academy lesson "Designing assignments for AI Fluency," part of the Teaching AI Fluency course. Its estimated time is 10 minutes. The exercise helps an educator create a comprehensive assignment that develops and assesses AI Fluency, and it continues an earlier conversation with an AI about assessment design.